**How do I tell where an Agent Skill came from in a Skills API response? An older snippet I found compares `source` with the string `"anthropic"`.**

That snippet targets the `skills-2025-10-02` beta, where `source` is a plain string, either `"custom"` or `"anthropic"`. In the current Claude Skills API, called without that header, `source` is an object. A custom Skill looks like this:

```json
{"type": "custom"}
```

Read `source.type` rather than comparing `source` itself to a string. The value differs too: the example catalog value in the current shape is `"anthropic_example"`. The snippet's string comparison still fits requests that keep sending the beta header, since those continue to receive the beta shape.